**Adding a plugin catalog from the admin console**

An organization that manages Claude Desktop on 3P in the Enterprise Admin Console registers its plugin catalog, known as a plugin marketplace, with these steps:

1. Open **Organization settings**.
2. Find **Desktop 3P** and go to its **Plugins** page.
3. Click **Add** under **Plugin marketplaces**.
4. Fill in the entry.
5. Finish with **Save changes**.

The list that receives the new entry is the one titled **Plugin marketplaces**.